**Q: I want the Sentry triage agent from claude-quickstarts on a different model. I can still do that with `COOKBOOK_MODEL`, can't I?**

Not anymore. The `COOKBOOK_MODEL` override belonged to the old anthropics/claude-cookbooks version of the Sentry × Claude Managed Agents example, and it was removed when the example moved to anthropics/claude-quickstarts. The model is now chosen in the agent's definition: set `model` in `agents/sentry-triage/agent.yaml`.

Because that is a change to the agent, follow the edit by re-running the setup script:

```
./agents/setup.sh
```

Running the script again after a YAML edit also re-pins the deployment to the new version of the agent.